A thinking summary and thinking titles are two alternatives to progress updates on Claude Platform. A summary of Claude's thinking is the choice when the reasoning should be visible too. Thinking titles are the choice for a status line during the time Claude is thinking. Progress updates differ from both: they are short notes written between tool calls, and they are not reasoning. Their display setting, `thinking.display: "updates"`, is in beta on the Messages API and leaves reasoning hidden.